**Is there an AI test for ordinary biology research chores?**

*I mean the daily stuff: reading a figure, looking something up in a database, handling sequences.*

LAB-Bench covers that ground. Among the four science benchmarks (standard tests for AI models) described in Claude Academy's AI Fluency for Scientists (beta), it is the one that tests everyday biology research tasks. It contains over 2,400 questions, all in multiple-choice format. Answering them requires the model to read papers and figures, look things up in databases, and work with DNA and protein sequences. A LAB-Bench score tells you only about those tasks, so compare them with your own daily work before relying on it.